**Q: I've got two WebSocket URLs from Zoom's `meeting.rtms_started` webhook. What order do I connect them in, and what happens on each?**

Signaling comes first and media second, according to the RTMS (Real-Time Media Streams) bot guide in the partner-built Zoom plugin from Anthropic's anthropics/knowledge-work-plugins repository.

On the signaling WebSocket, the bot generates an HMAC-SHA256 signature, sends a handshake message and receives a session confirmation.

After that, the bot connects to the media WebSocket. There it subscribes to the streams, which the guide lists as audio, video, transcription, share and chat, and it sends keep-alive pings. These are steps 3 and 4 of the guide's six-step flow, and processing the media data follows as step 5.